**Can my agent's code spin up other agents and save credentials from its sandbox?**

*Fun plan: an orchestrator agent writes a script that creates new agents and sessions, then stores vault credentials for them. It runs with limited networking. Any gotchas?*

That design runs into the Claude API restrictions on cloud sandboxes with `limited` networking in Claude Managed Agents (beta, header `managed-agents-2026-04-01`). Examples of where they matter:

- Sandbox code creates or updates agents, sessions, environments, or deployments.
- Sandbox code saves vault credentials or changes memory stores with API calls.
- Sandbox code uses a key or token from another Claude organization.
- Sandbox code redeems a fallback credit.
- A self-hosted worker runs inside the sandbox.

Your script matches the first two. Plan to make those calls from outside the sandbox, and note that these are examples, so other calls may be covered too.